**Q: When I query Claude skill usage over a date range, every number is just the daily values added up, right?**

Only some are. Sending `starting_date` to `GET /v1/organizations/analytics/skills` (the Claude API's beta Get Skill Usage endpoint, for Claude Enterprise plans, with the `read:analytics` scope) enables rollup mode, which aggregates over the range. Addable counters are summed across days. A distinct count is never summed where summing could double-count.

Such a field gets one of four treatments: recomputed exactly over the window, approximated with typical error under 2%, returned as null, or summed per day. The last applies to creation-event counts, whose per-day values cannot overlap, so that sum is exact. Each field's own description says which treatment it gets.